# Worked example: keeping a Bedrock VPC endpoint when the Enterprise Admin Console manages Claude Code

An administrator's computers carry Claude Code managed settings that send Bedrock requests to a VPC endpoint:

```json
{
  "env": {
    "ANTHROPIC_BEDROCK_BASE_URL": "<VPC endpoint address>"
  }
}
```

She sets up Bedrock on the Enterprise Admin Console's **Connection** page and leaves **Bedrock base URL** empty. Requests from Claude Code in the terminal now go to the provider's default address, because the console connection overrides the private address in the managed settings.

**Step 1: move the address into the console.** She enters the VPC endpoint in **Bedrock base URL**. From then on, Claude Desktop and Claude Code both use it.

**Step 2: clear the variables that block the connection.** The managed settings and the console now hold the same address. In that situation, Claude Code doesn't use the connection while the managed settings contain `ANTHROPIC_CUSTOM_HEADERS` or `CLAUDE_CODE_SKIP_BEDROCK_AUTH`, so she removes them. On another provider, she would remove that provider's version of the variable.

**Step 3: update `allowedProviders`.** Her managed settings include this list, so the console's provider has to be on it. A cloud base URL that isn't the provider's own service address would need two more changes: a `customEndpoint` entry in the list, and that exact address in the managed `env`, for example as `ANTHROPIC_BEDROCK_BASE_URL`. A gateway also needs `customEndpoint`, together with `ANTHROPIC_BASE_URL` set to the **Gateway base URL**, written with a lower-case host and no trailing slash.

**Step 4: check the model names.** The console doesn't clear `model`, `fallbackModel`, or `modelOverrides` from the managed settings. She removes any whose model names belong to a different provider than her connection.